Grace, a product manager, is about to demo her agent to colleagues who don't write code. The terminal fills with lines about each tool the agent uses, and she also wants a firm limit on how long the agent can keep working. In the Agent SDK workshop (anthropics/agent-sdk-workshop), two settings in a breakout's Python `config.py` control these things.

`VERBOSITY` defaults to `"verbose"`, which shows tool calls. Setting it to `"normal"` hides them. `MAX_TURNS` is a safety cap on the agentic loop, the cycle in which the agent keeps taking turns at its task, and it defaults to `30`.

```python
VERBOSITY = "normal"
MAX_TURNS = 30
```

Grace switches to `"normal"` for the demo and leaves the cap at its default. For debugging afterward, `"verbose"` brings the tool calls back into view.